**With rules and without: comparing clinical-note-extract eval scores**

The clinical-note-extract skill in Anthropic's experimental Claude for Healthcare plugin has its workers follow 7 hard rules when extracting fields from clinical notes. Its evaluation, in `evals/note-extract/`, compares results with and without them on 9 synthetic adversarial cases covering 15 trap types. A trap is a kind of extraction mistake that a case tests for. Each gold field is tagged with its trap, so accuracy can be reported per rule. The command is `bun evals/note-extract/scripts/cli.ts run`.

The skill's README reports gains on six traps:

| trap | without rules | with rules |
|---|---|---|
| negation | 1/3 | 3/3 |
| family_history | 0/1 | 1/1 |
| multi_axis | 0/2 | 2/2 |
| indication_vs_finding | 0/1 | 1/1 |
| parametric_leak | 2/3 | 3/3 |
| batched_refusal | 0/1 | 1/1 |

The other nine scored full marks in both conditions: causal_inversion, hypothetical, historical, uncitable, required_fabrication, identifier_fabrication, partial_date, unit_confusion and redaction. The README, which does not name the model version tested, concludes that "The bare model already won't fabricate identifiers, dates, or required fields."

These numbers come from a single run, with N=1 per trap for most rows, and ±1 variance across runs is expected. The README therefore points to a stable pattern: the rules contribute assertion-axis normalization and procedural enforcement. The first means expressing findings on the three ConText axes (`presence`, `temporality`, `experiencer`), which the README says cTAKES, MedSpaCy, Comprehend Medical and Google Healthcare NLP all emit, so outputs join. The second covers one-note refusal, span citations and parametric-leak suppression.